A successful request doesn't prove that every keyword in a Claude structured outputs schema took effect. Schema problems show up in two ways. Most unsupported features stop the request with a 400 error that gives details, while a few keywords pass and are then ignored. A headline field defined like this one may come back with fewer than 10 characters:

```json
{ "type": "string", "minLength": 10 }
```

The keywords `minLength` and `maxLength` are accepted but unenforced for both JSON outputs and tools with `strict: true`, so measure strings after you receive them. Claude 5.5 and earlier models differ in some rules.